In Claude Managed Agents (beta), an agent whose environment is self-hosted, or is a cloud environment with `unrestricted` networking, uses `web_search` and `web_fetch` without any limit from that environment. A developer who wants to narrow the domains those tools can use does so on the tool's entry in the agent toolset, by setting `allowed_domains` or `blocked_domains`.